A survey analysis tool counts its labeled Claude calls in a spreadsheet built from application logs. The developer distrusts it, since logs show what was sent rather than what arrived.

On the Claude API and Claude Models on Google Cloud (Anthropic managed), a usage report measures what Anthropic received. The label is a user profile ID, identifying one end customer. Call the usage endpoint of the Usage and Cost Analytics API, which is in beta and takes a beta header, with:

```text
group_by[]=user_profile_id
limit=1000
```

Omit `time_bucket_width` and choose a short, recent range, such as one day. Each user profile with usage gets a row, and one extra row, where `user_profile_id` is `null`, covers usage that named no profile. Page through the entire report first, then compare that row's `requests` with the total across all rows.